Marguerite runs office operations and never writes code; her company has turned Code off for her. She wants Claude to pull supplier orders in her chats and in a Monday morning recurring summary, but the ordering service needs a login.

The service reaches Claude Desktop on 3P as a plugin's remote MCP (Model Context Protocol) server, and she can sign in outside Code. She opens **Plugins**, selects the plugin, finds the server's row under **Connectors**, clicks the row's button, such as **Check status**, and then clicks **Connect**.

The sign-in works where Code is turned off. It covers tasks, chats and scheduled tasks in the Claude tab on that device. Signing in isn't tool approval, however: her Monday run asks for approval of the server's tools just as it does for other MCP tools that have no `toolPolicy` entry from the administrator.